Jonas approved three programs for Claude on his Mac: a web browser, his code editor and a native app he is developing. Claude works freely in the native app, only clicks in the editor and merely looks at the browser. He suspects a missing setting.

The difference is by design in computer use, the Claude Code CLI feature that lets Claude operate apps on macOS. How much control Claude gets depends on the app's category. Browsers and trading platforms are view only. Terminals and IDEs are click only. Most other apps receive full access. For the parts of his task that these levels limit, Claude Code has more precise tools that Claude tries before computer use anyway: Claude in Chrome for browser work, provided Jonas has set it up, and Bash for shell commands.